**Upgrade keeps it, downgrade drops it**

Direction decides what happens to earlier reasoning when a conversation changes Claude Mythos versions midway. Going from the newer model to the older one, the API discards the thinking blocks that the older model can't read and completes the request anyway. Going from older to newer, the reasoning is kept. In model names: `claude-mythos-5-2` reads thinking blocks from `claude-mythos-5-1`, while Claude Mythos 5.1 can't read those of Claude Mythos 5.2.